**`text_block`: reading the answer from a Messages API response**

`text_block` is the variable that the Claude Cookbook's knowledge graph guide uses to pull the answer out of a `claude-sonnet-5-5` response in the Anthropic Python SDK. It holds the first item in `response.content` whose `type` is `"text"`, or `None` when there is no such item. In the `None` case the code raises a `ValueError` that reports `response.stop_reason`. Otherwise it returns `text_block.text`.

```python
text_block = next((b for b in response.content if b.type == "text"), None)
if text_block is None:
    raise ValueError(f"No text block in response (stop_reason={response.stop_reason})")
return text_block.text
```